**When `/clear` is useful (Claude Agent SDK)**

`/clear` empties the conversation context, and its place is streaming input mode, the Claude Agent SDK mode in which you send multiple prompts over a single connection. There, history from earlier prompts is present, and `/clear` gives the next prompt a blank start. One-shot calls do not need the command. Start a fresh `query()` instead, since a new call already begins with empty context.